**Q: Scores in my Claude API eval move between runs. I've been putting all of it down to the model's sampling. How would I know if that's wrong?**

The scoring step may be contributing too. Take one fixed model output and run the grader on it twice. Because the output is identical both times, any change in the result comes from the grader.

If the two results match, you have evidence that the grader is deterministic. If they differ, you have grader variance stacked on top of model variance, and your run-to-run movement has two sources. A grader that varies needs its variance measured and reported with the results. The requirement for a sound eval is a grader that is either deterministic or has known, measured variance.